# How to check Anthropic Go SDK support for Managed Agents sessions and environments

Several September 2026 releases of the Anthropic Go SDK (anthropic-sdk-go) extended what a Go program can do with Managed Agents. Work through these steps with your installed version number at hand.

1. **Review tool permissions.** Auto mode tool permissions for Managed Agents arrived in 1.72.0, on 2026-09-10. An older release predates that support.

2. **Look at how repositories are mounted.** The same 1.72.0 release added support for mounting a GitHub repository in a session with no `authorization_token`. The addition applied to public repositories.

3. **Extend the session error handling.** Version 1.77.0 (2026-09-30) added repository error types to Managed Agents session errors. A program that mounts repositories should account for them where it inspects those errors.

4. **Update the idle event handler.** Also in 1.77.0, session idle events gained a refusal stop reason and `stop_details`. A handler written before that release has no branch for a refusal, so add one.

5. **Check processes that share work in environments.** Version 1.74.0 (2026-09-18) let `HandleItem` continue a lease that another process had already started.

6. **Note the platform client.** That 1.74.0 release also introduced a client for Claude on Microsoft Foundry, a separate addition from the environments change.

For a program that wants tokenless public repository mounts, lease continuation and refusal details together, 1.77.0 was the first release to have all three.